The technical lead of a small events agency is planning a Windows program that will appear in a client's meeting with a moving picture, a voice track and a slide feed. Before estimating the work, he asks how many separate pieces his team must write.

The answer is three, one per kind of media. According to the send-raw-data example in the Zoom plugin for Claude (partner-built/zoom-plugin in anthropics/knowledge-work-plugins), the Zoom Meeting SDK for Windows offers three "send" interfaces for raw data:

- `IZoomSDKVideoSource` is the virtual camera and sends video.
- `IZoomSDKVirtualAudioMicEvent` is the virtual microphone and sends audio.
- `IZoomSDKShareSource` is the virtual share source and sends a screen share.

His moving picture goes through the first, the voice track through the second and the slides through the third.